`setting_name` on a control in Security posture results from Claude Platform's Compliance API gives the `name` of the entry in the organization's effective settings that the control reads. It is `null` when the control reads no such entry. Code that compares values should look this name up in the effective settings of the same organization. That lookup can come back with nothing, and a single `setting_name` can be shared by two controls.